Java code that sends a raw JSON schema for Claude's structured outputs gets the schema-conforming JSON back as text in a content block. To read it with the Claude Java SDK, stream the response content, flatten it to text blocks, take the first one and call `.text()`. The resulting string becomes a Jackson `JsonNode` through the `readTree` method of `ObjectMapper`.

```java
import com.fasterxml.jackson.databind.JsonNode;
import com.fasterxml.jackson.databind.ObjectMapper;

// createParams is the MessageCreateParams holding the schema
var response = client.messages().create(createParams);
String json = response.content().stream()
    .flatMap(contentBlock -> contentBlock.text().stream())
    .findFirst().orElseThrow().text();
JsonNode contact = new ObjectMapper().readTree(json);
```